"Is not supported when thinking is disabled on this model" appears in the Claude API 400 error for `xhigh` or `max` effort with thinking off on Claude Opus 5, Claude Sonnet 5.5 or Claude Haiku 5.5. It has two remedies. To keep thinking off, lower `output_config.effort` to `high`:

```json
{
  "model": "claude-haiku-5-5",
  "thinking": {"type": "disabled"},
  "output_config": {"effort": "high"}
}
```

The other remedy is adaptive thinking, which a request gets by omitting `thinking` or by setting it to `{"type": "adaptive"}`.